**Can the Compliance API give us transcripts of what people do with Claude in Excel and Outlook, or is that still in testing?**

It is generally available. Anthropic's Claude changelog announced that the Compliance API's local session endpoints reached general availability for Claude for Microsoft 365 sessions. Four applications are covered: Excel, PowerPoint, Word, and Outlook. The changelog entry is titled "Compliance API transcripts of Microsoft 365 sessions are now generally available," so transcripts of Claude sessions in those four apps can be retrieved through the Compliance API. If you want them, the local session endpoints are the part of the API to look at.